**Self-test: true or false on Claude Managed Agents scheduled deployments**

A scheduled deployment in Claude Managed Agents (beta, header `anthropic-beta: managed-agents-2026-04-01`) runs an agent on a cron schedule, and a `deployment_run` record documents each trigger attempt. Decide on each statement before reading its answer.

**1. Changing a deployment's configuration requires creating a new one.**
False for a deployment that has not been archived. `POST /v1/deployments` creates a deployment, and `POST /v1/deployments/{deployment_id}` (UpdateDeployment) changes its configuration.

**2. An archived deployment can still be edited.**
False. `POST /v1/deployments/{deployment_id}/archive` is terminal: the schedule stops and the deployment becomes immutable. Pausing is the reversible way to stop scheduled triggers.

**3. A daily deployment paused for three days fires three times when unpaused.**
False. `POST /v1/deployments/{deployment_id}/unpause` resumes from the next occurrence and performs no backfill, so the missed firings do not happen.

**4. A webhook event gives enough information to fetch the run it concerns.**
True. Events of the `deployment_run.*` family include `data.deployment_run_id`, which is the path parameter for `GET /v1/deployment_runs/{deployment_run_id}` (GetDeploymentRun).

**5. A failed run's `error.type` always concerns an archived resource.**
False. `agent_archived_error` and `environment_archived_error` are two example values, but `vault_not_found_error` and `session_rate_limited_error` are examples too.

**6. Code may assume that those four error types are the only ones.**
False. They are examples, so a handler that branches on `error.type` should include a default case for other values.